A finance director is doubtful that an assistant can relate a failed card charge to a later downgrade and an eventual cancellation, since she thinks of those as separate records. She asks how answers that cross several kinds of billing event are possible with the Chargebee plugin for Claude. The plugin's marketplace listing gives its explanation: these cross-references work because Chargebee holds the full commercial event chain in one linked data model. The listing names four parts of that chain, which are payment events, plan changes, invoice records and cancellation reasons, and describes them as "all connected, all timestamped". This is the listing's own account of why questions such as renewal risk or payment failure patterns can be answered from Chargebee data.